**Briefing: the Microsoft Dataverse connector on the claude.com marketplace**

Microsoft Dataverse appears on the claude.com marketplace as a connector, meaning a listing that links an AI assistant to an outside system so that the assistant can work with the data kept there. The listing is at https://claude.com/marketplace/plugins/dataverse-connector and carries an "Add to Claude" link that opens in a new tab.

The listing describes its purpose in two places. Its short tagline reads "Query, create, update, and search your Dataverse data." Its longer description adds deletion to that list: "Connect AI assistants to Microsoft Dataverse to query, create, update, delete, and search data in Dataverse." Taken together, the connector covers five kinds of operation for AI assistants such as Claude, and three of them (create, update and delete) change data as opposed to only reading it.

The connector does this work through tools, which are the named actions that it makes available to the assistant. There are eleven, shown on the listing in this order:

1. `create_record`
2. `describe_table`
3. `list_tables`
4. `read_query`
5. `update_record`
6. `create_table`
7. `update_table`
8. `delete_table`
9. `delete_record`
10. `search`
11. `fetch`

Two of the eleven names begin with "create", two with "update" and two with "delete". In each pair, one tool is named for records and the other for tables. The remaining five are `describe_table`, `list_tables`, `read_query`, `search` and `fetch`.